**Which tool arguments is the model told to write as JSON?**

Lists and objects are the ones to be written in JSON format; strings and scalars are to be given as they are. The model is also informed that spaces in string values are not stripped, that its output needn't be valid XML, and that regular expressions parse it. A developer doesn't author these instructions. They are part of the tool use system prompt, the special prompt that the Claude API generates when a request has the `tools` parameter.